A fintech team updates the Helm release that exposes its ledger tools to Claude, and the new pods keep failing and restarting. They need to know which log explains it.

For a Claude Enterprise MCP tunnel, the pod's status decides. With `Init:Error` or `Init:CrashLoopBackOff`, they read the `check` container:

```bash
kubectl -n mcp-tunnel logs <pod> -c check
```

A certificate error there leads to the causes of `tls handshake failed`. For any other error, they correct the value that it names and apply the change.

With plain `CrashLoopBackOff`, they read both the tunnel client and the proxy:

```bash
kubectl -n mcp-tunnel logs <pod> -c tunnel-client --previous
kubectl -n mcp-tunnel logs <pod> -c mcp-proxy --previous
```

They then correct the value that the error names and apply the change. An install with another name uses it in place of `mcp-tunnel`.